A junior developer named Tomás made a request for an item from a Claude chat and got back a title, a size and a timestamp, but none of the actual text. He suspects that he broke something.

Nothing is broken. Tomás called this endpoint of the Claude Compliance API:

```
GET /v1/compliance/apps/artifacts/{artifact_version_id}
```

It returns metadata for an artifact version, meaning descriptive fields such as `title`, `size_bytes` and `created_at`, and it leaves out the content body. The body comes from the sibling endpoint, whose path is the same with `/content` added at the end:

```
GET /v1/compliance/apps/artifacts/{artifact_version_id}/content
```

To get both the description and the text, Tomás sends two requests with the same artifact version ID, one to each path.